Setting `always_ask` or `auto` on a custom tool in Claude Managed Agents (beta) applies a permission policy, which is the rule that decides whether the model's call to that tool runs. With a self-hosted sandbox, the setting needs matching infrastructure: serve the tool from a process the sandbox cannot reach. The policy has no effect on other code on the worker's host, so if the tool sits within reach, a `bash` command run by the agent can get to its code or credentials without making a tool call at all.